Caylent Accelerate, the agentic delivery system that the cloud consultancy Caylent built on the Claude Agent SDK, handled an Oracle database migration for a software asset management company. Anthropic's Caylent case study reports that the job covered 257 Oracle objects and had been scoped at roughly 1,486 hours. Accelerate finished it in about 268 hours. The case study puts that reduction at 82% and values it at $202,000 in savings.